**From finding AI search gaps to acting on them**

Moving agents beyond pointing out where a brand lacks visibility in AI search, so that they act on the gap autonomously, was the goal that Anthropic's customer case study described for one of its customers. The autonomy was to come with the right human checkpoints built in. That customer is AirOps, a startup that helps marketing teams measure AI visibility and produce content, and whose agents run on Claude. The case study framed the goal as a future the company was building toward.